Several properties of a Claude Managed Agents session can still change after creation. An application can retitle it (`title`), revise its `metadata`, override the tools or MCP servers for that idle session (`agent.tools`, `agent.mcp_servers`), or adjust an existing cost cap (`budget`). In this beta API, all of these edits go through a single operation, UpdateSession, sent as `POST /v1/sessions/{session_id}`.